If `git commit` fails when Claude runs it as a sandboxed command in Claude Code, check whether you have blocked sandboxed writes to the repository's `.git` folder. That block, a protection against malicious files being planted in git data, makes git commands that write fail inside the Bash sandbox. For anyone setting it up from a linked worktree, the correct target is the main repository's `.git` folder.